**Q: I noticed a settings folder in Anthropic's claude-code-playground repo. Those are the configurations Anthropic recommends for Claude Code, right?**

No. The `claude-code/settings/` directory in anthropics/claude-code-playground on GitHub collects example `settings.json` files and fragments for Claude Code, but they are personal setups from people on the team, shared as-is. The README for the parent `claude-code/` directory says of all its entries, "These are personal setups shared as-is, not recommendations." The examples in the settings directory cover permissions, environment, hook registration, and model and tool preferences. They show how individual people actually configure Claude Code. For the full reference, the directory's README points to the Claude Code settings documentation at https://docs.claude.com/en/docs/claude-code/settings.